# Financial analysis in [Retiring] Intuit QuickBooks

The Claude marketplace listing for [Retiring] Intuit QuickBooks, a connector that will stop working in January 2027, says that it turns a business's financial data into "clear, decision-ready insights" and now takes action on that data too. This passage covers the analytical half of that claim.

Three measures of financial condition come first: profitability, cash flow and balance sheet health. Among the listed tools, `profit-loss-generator` and `profit-loss-quickbooks-account` carry profit and loss in their names, while `cash-flow-generator` and `cash-flow-quickbooks-account` carry cash flow. The balance sheet appears as `qbo_accounting_get_balance_sheet`.

Benchmarking sets those results in context. The connector compares a business's performance with that of similar businesses in the same industry and region. The tool list includes `benchmarking-against-industry`, `benchmarking-quickbooks-account` and `industry-recommendation`.

A second group of questions concerns money owed in each direction. A/R stands for accounts receivable and A/P for accounts payable. The listing says that A/R and A/P aging let a user see who owes the business money and which bills are coming due. Two tools name receivables aging, one as a summary and one in detail: `qbo_accounting_get_ar_aging_summary` and `qbo_accounting_get_ar_aging_detail`.

Revenue is the final topic. Sales can be broken down by customer or by product to find what is driving revenue, and the matching names are `qbo_accounting_get_sales_by_customer_summary` and `qbo_accounting_get_sales_by_product_summary`. One more tool shares the `qbo_accounting_` prefix: `qbo_accounting_get_product_service_list`.